Claude Code Action, the GitHub action for running Claude Code on PRs and issues, supports these GitHub events:

- `pull_request` or `pull_request_target`: PRs opened or synchronized
- `issue_comment`: comments created on issues or PRs
- `pull_request_comment`: comments made on PR diffs
- `issues`: issues opened or assigned
- `pull_request_review`: PR reviews submitted
- `pull_request_review_comment`: comments made on PR reviews
- `repository_dispatch`: custom events triggered via API

Its custom automations documentation also lists `workflow_dispatch`, for manual workflow triggers, but marks it "coming soon".